# Worked example: checking a Claude Code policy against installed versions

An administrator on a claude.ai Team plan drafts this `managed-settings.json`. Most machines run Claude Code v2.1.273, and a few still run v2.1.230.

```json
{
  "channelsEnabled": true,
  "allowedChannelPlugins": ["telegram@claude-plugins-official"],
  "blockedMarketplaces": [
    { "source": "github", "repo": "untrusted/*" }
  ],
  "disableCommandPluginSources": true,
  "syncClaudeAiPlugins": false
}
```

**The owner wildcard.** `"untrusted/*"` in a `github` entry blocks every marketplace repository under that GitHub owner. The `"owner/*"` form needs v2.1.223 or later, which both groups meet.

**Command sources.** `disableCommandPluginSources` needs v2.1.229, so v2.1.230 qualifies. The key also blocks a marketplace's `headersHelper` command unless managed settings declare that marketplace, but this part needs v2.1.238 or later, which the older machines lack.

**The channel allowlist.** Channel plugins push messages into sessions, and the draft names one with a `"plugin@marketplace"` string. That form needs v2.1.267 or later. On v2.1.230 the whole `allowedChannelPlugins` value is rejected because it contains a string. The equivalent object, with `marketplace` and `plugin` strings, avoids the problem. To enable channels and allow only Telegram from the official Anthropic marketplace, the administrator rewrites those two keys:

```json
{
  "channelsEnabled": true,
  "allowedChannelPlugins": [
    { "marketplace": "claude-plugins-official", "plugin": "telegram" }
  ]
}
```

**Plugin sync.** `syncClaudeAiPlugins` needs v2.1.273 or later, so only the newer machines meet its requirement. It governs the plugins enabled for a person's claude.ai account, which Claude Code downloads to `~/.claude/plugins/synced/` and loads as `<name>@synced` in terminal sessions signed in with that account. Syncing is on when the key is unset or `true`, and `false` turns it off.